One model without a public list price is enough to block a budget update on a Claude Managed Agents session. The requirement covers all the models that the session can run. When any of them lacks a public list price, a request that sets `budget`, the enforced spend ceiling, on the beta Update Session endpoint (`POST /v1/sessions/{session_id}`) is rejected with the reason `model_not_budgetable`.